**From a session ID to a sandbox name**

An esports statistics site has an alert that names a session, `sesn_local_011CZkZAtmR3yMPDzynEDxu7`, on self-hosted Claude Managed Agents. The developer is scrolling through cluster objects by eye to find which sandbox runs it.

A label does this directly: `anthropic.com/session-id=<session ID>`, in the `cma` namespace. The object to query depends on the cluster. On GKE, query `sandboxes`:

```bash
SANDBOX=$(kubectl -n cma get sandboxes \
  -l anthropic.com/session-id=sesn_local_011CZkZAtmR3yMPDzynEDxu7 \
  -o jsonpath='{.items[*].metadata.name}')
```

On other Kubernetes, query `sandboxclaims` and read the name from the claim's status:

```bash
SANDBOX=$(kubectl -n cma get sandboxclaims \
  -l anthropic.com/session-id=sesn_local_011CZkZAtmR3yMPDzynEDxu7 \
  -o jsonpath='{.items[*].status.sandbox.name}')
```

If nothing matches, she checks the ID and the namespace. An empty result is also expected minutes after a session ends, when its sandbox has been deleted, though a `Terminating` pod can still be running its code.